**Choosing a command in the Claude for Microsoft 365 Install plugin**

The Claude for Microsoft 365 Install plugin sets up cloud access for the Claude Office add-in, and its slash commands each address a different need. The cases below match four common situations to the command built for them.

*Certain add-in features should be on or off.* Use `/access-policies`. It builds the `access_policies` value, which the plugin's listing describes as "the granular, IAM-shaped way to allow or deny add-in features". IAM stands for identity and access management.

*Users need their own MCP servers, skills or dynamic config.* Use `/bootstrap`. This command builds the bootstrap endpoint, which covers per-user MCP (Model Context Protocol) servers, skills and dynamic config.

*The deployment is not behaving as expected.* Use `/debug`. It diagnoses deployment issues, and the examples given for it are stale config, connect failures and a missing add-in.

*A user's machine is about to be rebuilt.* Use `/export-data` before the rebuild takes place. It exports a copy of four things belonging to that user: add-in chat history, skills, MCP registrations and settings.

The first two commands build something for the deployment, a value in one case and an endpoint in the other. The last two deal with a deployment that already exists, either by diagnosing its problems or by copying out a user's data.